**Three Gusto blockers explained by payroll-prep**

The payroll-prep skill in Anthropic's small-business plugin gives plain-English readings of three example Gusto payroll blockers:

- "check payments unsupported": the company pays by paper check, which the integration cannot stage, so the owner runs that part in Gusto directly.
- "bank account not connected via Plaid": the owner connects the bank in Gusto's settings.
- "hourly employees unsupported": this can block at the account level even when the run is salaried-only.